**At what share Claude Desktop starts to warn**

At 80% of a 5-hour limit on an LLM gateway, a user of Claude Desktop 20.3155.0 or later sees no warning for that limit, since its threshold is 90%. An older version would already warn, because it uses 75% and then 95% for any limit. From 20.3155.0, the weekly limit triggers at 75%, and the spend limit at 75% and again at 95%. With several thresholds passed, the closest limit is the one reported. The warning is the notice above the message box.